Saving the output of `curl -N -D - .../v1/messages` to a file gives a verbatim record of a streaming HTTP response: status line, response headers, blank line, and then a `text/event-stream` body of `event:`/`data:` frames, with `ping` and `message_stop` among them. The Anthropic SDK shared accumulator fixtures, which test the code that folds stream events into a message, store a capture of this form for each case as `<case>.txt`.